**Why a never-expiring MCP webhook client still checks in**

A client whose MCP webhook subscription never expires can miss useful information if it goes completely silent. Its cursor stops moving when no events arrive, delivery problems stay unseen, suspended delivery stays suspended, and a changed event descriptor goes unnoticed without a live connection. The MCP Events Extension (SEP-3415, created 2026-10-05) addresses the first three with an occasional `events/subscribe`, whose response includes `deliveryStatus`, and the last with a periodic `events/list`. Clients SHOULD make these calls, although the subscription stays correct without them.